An open-source maintainer, Lucía, triages bug reports in Linear and wants the agent to have her project's code available while it works on an issue.

The Linear × Claude Managed Agents quickstart in anthropics/claude-quickstarts lists a GitHub repo extension for this. It mounts a repository into the session container by passing a resource of type `github_repository` on `sessions.create`, the call that starts each Managed Agents session:

```
resources: [{type: "github_repository", ...}]
```

The `...` stands for the remaining fields. Session-side edits in this quickstart belong in `src/agent.ts`. The project's `CLAUDE.md` says to add extensions like this after the base bridge works, and to pull the exact shape from the `/claude-api` skill's `shared/managed-agents-*.md` docs instead of guessing field names.